The review-reputation skill belongs to Anthropic's Small Business plugin, kept in the GitHub repository anthropics/knowledge-work-plugins. It lists one required backbone connection, which can come from any of three categories. The first is a CRM: HubSpot, Monday.com, Salesforce or Zoho CRM. The second is a payments connector: PayPal, Square or Stripe. The third is a storefront: Shopify or Square. One connection from any category meets the requirement. The skill's `sources.md` reference file also states that it works on day one with nothing connected at all.